**Fast and cheap, or deep and thorough**

An application handling easy requests where quick replies matter has different needs from a coding agent or a hard reasoning problem. For the first kind, Claude Platform can deliver markedly shorter response times and lower cost through the `low` effort level. The second kind benefits from moving up the scale. Both are handled by one control, the effort parameter, whose level should be chosen to fit the task at hand.